# Five misconceptions about deploying a Claude Enterprise MCP tunnel

**"Docker Compose is the route for every environment."** It is the route for a Linux host or VM. A Kubernetes deployment of the tunnel stack uses Helm.

**"Any machine with Docker installed is ready."** The Docker Compose setup calls for Docker Compose 2.24 or later, cosign 3 or later, OpenSSL 3, and a user who has access to Docker and `sudo`. The commands are written for bash or zsh.

**"The images are signed, so pulling them proves they're genuine."** Anthropic's release workflow does sign the Helm chart and the two images, `tunnel-gateway` (the proxy) and `tunnel-client`. Docker never looks at those signatures, and neither do Helm or Argo CD. The engineer verifies signatures and provenance with cosign ahead of every install or upgrade, not only the first.

**"Bringing my own CA keeps its key out of the deployment."** The proxy, `mcp-proxy`, needs a server certificate from a certificate authority (CA) that the tunnel trusts, and two options count as your own certificates. With *your own CA*, you create the CA and its key sits in the deployment. That option exists for deployments that can't have a setup token (an Owner-created token for adding or revoking a CA) or can't access `api.anthropic.com`. Only *your own server certificate* keeps the CA key outside.

**"Supplying my own server certificate is a last resort."** It is the first option to evaluate, and you pick the first one that fits. It fits when the CA key must stay out of the deployment. In exchange, you create a dedicated CA, and issuing and renewing the certificate become your jobs.